A data scientist at a family office has holdings in a pandas DataFrame and sector weights in a dictionary. So far she has been retyping the figures into sentences whenever she asks Claude for a spreadsheet.

Anthropic's Excel skill (`xlsx`) can receive that data inside the prompt itself. The Claude Cookbook notebook "Claude Skills for financial applications" builds its prompt as a Python f-string, rendering tables with `to_string()` and dictionaries with `json.dumps`. A shortened version looks like this:

```python
portfolio_excel_prompt = f"""
Section 1 - Holdings (top of sheet):
{portfolio_df[["ticker", "name", "shares", "market_value"]].head(10).to_string()}

Section 1 - Sector Allocation:
{json.dumps(sector_allocation, indent=2)}
"""
```

The column list picks the fields to show, and `head(10)` limits the table to the first ten rows. The notebook also notes that structured data (JSON/CSV) is more token-efficient than prose. It requires Anthropic's Python SDK 2.0.0 or later.